**Q: So I'm limiting a new Claude API Workspace to the "us" inference geo. Do I also have to touch the default geo setting, or will it sort itself out?**

Set it explicitly. In the beta Create Workspace endpoint (`POST /v1/organizations/workspaces`), `data_residency.default_inference_geo` is the inference geo applied when requests omit the parameter. It accepts `"global"` or `"us"` and defaults to `"global"`. The value must be a member of `allowed_inference_geos` unless `allowed_inference_geos` is `"unrestricted"`. With a list of only `"us"`, the default value `"global"` is not a member, so send both fields:

```json
{
  "name": "US inference",
  "data_residency": {
    "allowed_inference_geos": ["us"],
    "default_inference_geo": "us"
  }
}
```

The membership rule doesn't apply when `allowed_inference_geos` is `"unrestricted"`, and either default works in that case.